**I'm writing my own parser and assumed the batch list comes back as a bare JSON array. What does the top level actually look like?**

The top level is an object with four fields, and the array sits inside it. When you call List Message Batches on the Claude API (`GET /v1/messages/batches`, documented in the beta API reference), the response holds:

- `data`: an array of `BetaMessageBatch` objects, which are the batches themselves.
- `first_id`: a string or null, the first ID in `data`.
- `last_id`: a string or null, the last ID in `data`.
- `has_more`: a boolean that says whether more results exist in the requested page direction.

Your parser should read the batches from `data` and declare both `first_id` and `last_id` as nullable, since either can be null.